**Automatic cleanup of local sessions**

Automatic cleanup of session data from Claude Code (local mode) and Cowork (local mode) runs only when a member opens the app. If the app isn't opened, the cleanup doesn't run on that computer. A Claude Enterprise organization under the unified HIPAA configuration should keep full-disk encryption on and wipe a member's computer when that person leaves, because securing and deleting local data is the organization's job.